**Domain lists and wildcards in `allowedEgressHosts`**

`allowedEgressHosts`, the egress allowlist of Claude Desktop on third-party (3P), permits specific domains when set to a list of hosts:

```json
["docs.example.com", "*.example.corp"]
```

A wildcard matches one or more leading subdomain labels: `*.example.com` covers `a.example.com` and `a.b.example.com`, but not `example.com` itself. Hosts that many organizations share carry a risk. A listed cloud provider API endpoint, for instance, is reachable from the agent's shell with any account's credentials, so a command can send data to an account outside your organization.